# Design note: steps that Claude Code 2.1.269 removed, and safeguards that it added

Several changes in Claude Code 2.1.269 (September 11, 2026) can be sorted by whether they took a step out of a task or gave the user a chance to back out.

## Steps removed

*A second cloud session.* Before this release, `/ultrareview --post` started another cloud session in order to post its pull request comment. The command was changed to post the PR comment directly when the findings arrived and to print the link to that comment.

*An approval pause.* Artifact database reads used to stop for working-folder approval. The release ended that pause for reads that save into the session scratchpad, and the change was limited to those reads.

*A tool-search round trip.* A Model Context Protocol (MCP) server marked `alwaysLoad` can finish connecting after a conversation has begun. In first-party sessions with telemetry disabled, 2.1.269 made such a server usable on the following turn with no tool search in between.

## Safeguards added

*A confirmation for organization-wide actions.* In Claude Tag admin settings, the Connect all and Disconnect actions on a GitHub installation gained a confirmation dialog. Its purpose was to guard against accidental changes that affect the whole organization.

*A way to retract a message.* Claude Code on the web gained the ability to withdraw a message waiting in a cloud session's queue. Pressing Esc or Up, or removing the message from the queue, returned the text to the message box. This applied only while Claude had not yet read the message.